A research agent for equity analysts makes several Claude calls per task, and its developer is hill-climbing an eval (changing the app and rerunning fixed test cases) to make it feel faster. Each result row has a single `latency_s` field, and he is unsure what to put there: the last call, an average of calls, or the total.

The value depends on which wait the latency work chose to shorten. Each row's `latency_s` holds that task's value on the chosen wait metric:

- For time to finish, it is the whole task's seconds.
- For a first-token metric, it is the first call's value.

If analysts wait for the completed report, he records the full duration of each task. If the complaint is a blank screen before any text appears, he records the first-token figure from the task's first call.